Repeated mistakes can be written for Claude Code as direct "do not" statements with a short reason attached. In the repo for an insurer's customer portal, one such line forbids logging request or response bodies in the claims-api backend, since they can hold PII (personally identifiable information). Another forbids bumping dependency versions, which the platform team owns. Claude Academy's AI-native SDLC playbook collects both in its example CLAUDE.md, the context file read each session, under the heading "Things Claude gets wrong."